**All my Claude API batch results say "succeeded," so none were refused, correct?**

That doesn't follow. In a batch, a refused request is still reported with `result.type: "succeeded"`. It isn't marked as an errored result, so filtering on the result type misses it.

Look inside the result's message instead. A refused one has `stop_reason: "refusal"`, along with a `stop_details` object identical in form to what a refusal outside a batch returns, including `category` and `explanation`. When you process batch output, test each succeeded message's `stop_reason` before you use its content.